A weather-alert startup moved its agent's command execution onto its own VMs last quarter. Now it wants the model calls to go to a provider it picks, and it cannot find a way to do that in its current setup.

The startup is using self-hosted sandboxes in Claude Managed Agents. That option hands you only the workspaces where the agent's tools run, while Anthropic keeps both the service and the model. The service means the API, the agent loop, and the storage for agents, sessions, and session history.

Self-hosted Claude Managed Agents extends the arrangement: you host the sandboxes and the service. Of the three options (cloud sandboxes, self-hosted sandboxes, and self-hosted Managed Agents), it is the only one in which the model can run at a provider that you choose as well as at Anthropic. The startup requests access from its Anthropic account team.